**Can my deployment stream thinking summaries? A decision guide**

Streaming thinking summaries suits a product that wants to display a summary of Claude's reasoning as it arrives and then the answer, letting people follow how the answer was reached. Three checks settle whether it is available to you.

**Platform.** The feature is stable, not beta, on each of these:

- Claude API
- Amazon Bedrock
- Amazon Bedrock (bedrock-runtime)
- Claude Platform on AWS
- Claude Models on Google Cloud (Anthropic managed)
- Claude Models on Google Cloud (Google managed)
- Microsoft Foundry

**Model.** Your model ID has to be one of the supported ones, grouped here by family:

| Family | Supported IDs |
|---|---|
| Fable | `claude-fable-5-2`, `claude-fable-5-1`, `claude-fable-5` |
| Mythos | `claude-mythos-5-2`, `claude-mythos-5-1`, `claude-mythos-5`, `claude-mythos-preview` |
| Opus | `claude-opus-5-6`, `claude-opus-5-5`, `claude-opus-5`, `claude-opus-4-8`, `claude-opus-4-7`, `claude-opus-4-6`, `claude-opus-4-5-20251101` |
| Sonnet | `claude-sonnet-5-6`, `claude-sonnet-5-5`, `claude-sonnet-5`, `claude-sonnet-4-6` |
| Haiku | `claude-haiku-5-5`, `claude-haiku-4-5-20251001` |

**Data retention.** The feature is eligible for zero data retention (ZDR). Restrictions apply to Covered Models, so ZDR eligibility for the feature does not mean that every model is free of conditions.

When the platform and model both qualify, the remaining step is in the request. Set `display` to `"summarized"` within the `thinking` field. A Python SDK request to Claude Opus 5.6 (`claude-opus-5-6`), for instance, passes `thinking={"type": "adaptive", "display": "summarized"}`.